**Q: When a response from the Claude beta Messages API stops, how can I tell whether that stop comes with a resumption token? And do refusals work the same way?**

Look at `BetaStopDetailsResumption`, which has two forms. `BetaResumptionAvailable` means the stop has a token. `BetaResumptionUnavailable` means the stop has no token, and it looks like this:

```json
{"type": "unavailable"}
```

Refusal stops use a different union, `BetaRefusalStopDetailsResumption`. It shares the `BetaResumptionUnavailable` form, but its other member is `BetaResumptionAvailableOnOtherModel` rather than `BetaResumptionAvailable`. Code that handles both general stops and refusal stops can treat the unavailable case in one place, but it needs separate branches for `BetaResumptionAvailable` and `BetaResumptionAvailableOnOtherModel`.